**Chatbase and its Claude connector**

Chatbase has a plugin in the Claude marketplace, and it is the official Chatbase customer support MCP server and Claude connector. An MCP server gives a client such as Claude a set of named tools to call. This one lets Claude act inside a Chatbase workspace: working help desk tickets, fixing wrong answers, updating knowledge, and reviewing conversations, leads and calls.

The marketplace listing describes Chatbase as an AI customer support platform and AI agent builder, aimed at customer service and customer experience. Teams use it to train AI chatbots on their own documents, their help center and private data, which together form a no-code knowledge base.

According to the listing, a trained agent can meet customers in several places. It runs as live chat on a company's website, WhatsApp, Instagram, Messenger, Slack and email, and it can serve as an AI voice agent on the phone. When a person needs to take over, the human handoff goes through the Chatbase help desk, HubSpot or Salesforce.

The listing also says these agents do more than answer questions. They take ecommerce actions such as Shopify orders and Stripe refunds, and they handle lead generation and lead capture, with the leads sent to a CRM or to Zapier.

Connecting Claude to all of this requires a Chatbase account. The server is remote, so there is nothing to install, and the user signs in with Chatbase over OAuth 2.1 without an API key. The same server works in Claude, in Claude Code and in any MCP client.